**What changes in a pod when a font foundry's agent starts handling files**

A type foundry runs self-hosted Claude Managed Agents sandboxes on Kubernetes, using its own image with font tooling installed. It now wants the agent to open attached design files and hand back specimen sheets, and the cluster owner asks what that costs and what could break.

Moving files in and out belongs to the Files API, in preview on self-hosted servers. On Kubernetes, each sandbox pod needs an extra container to do the copying. That container raises the pod's limits by 0.5 CPU and 128 MiB of memory.

The risk lies in the order of work. Before copying is turned on, every sandbox image, including the foundry's custom one, has to be built with the scripts and `ant` version found in the release's archive. With an earlier image, new sandbox pods can't run any session.